Section 10.1.4 of the FDA/NIH clinical protocol template in Anthropic's clinical-trial-protocol skill offers example text on withdrawing consent for biosample storage. During the conduct of the study, an individual participant can choose to withdraw consent to have biological specimens stored for future research. The text adds a caveat: withdrawal of consent for biosample storage may not be possible after the study is completed.